# Decision guide: checking and fixing an Asana V2 MCP connection in Claude Code

This guide applies once an Asana OAuth app exists and Asana's V2 MCP server has been added with `claude mcp add`, following the Asana plugin in anthropics/claude-plugins-official.

**Has the browser opened on an Asana consent page?** That is expected on first use. Claude Code opens it, and you approve the request.

**Is the connection working?** Run `/mcp` and look for `asana` listed as **connected**. Then try a request such as "list my Asana workspaces".

**Do you see `invalid_redirect_uri`?** The redirect or the port does not match. Compare the Redirect URL registered in your Asana app with the `--callback-port` value you passed. The setup uses `http://localhost:8080/callback` for the first and `--callback-port 8080` for the second, and the two must agree.

**Are you tempted to replace `localhost`?** Keep it. Claude Code runs locally and receives the OAuth callback on your own computer, so a `localhost` redirect is the correct one.

**Do you see `invalid_client`?** The client ID or the client secret is wrong. Check both against the values shown for your app in the Asana developer console.

If you started from the plugin's `/asana-setup` command, help with these two errors is part of it: the command instructs Claude to offer troubleshooting for `invalid_redirect_uri` and `invalid_client` after it has printed the setup steps.